Marta manages laptops for an architecture studio and ships every application version through her own software pipeline. She wants Claude Desktop to stay on the version she deployed until she chooses the next one.

The managed-configuration key `disableAutoUpdates`, shown as "Block auto-updates", does this. It is a boolean with a default of `false`, available since version 1.2581.0. Setting it to `true` stops Claude Desktop from fetching updates entirely, with no time limit. The block does not lapse after some period, so Marta has to push each new version herself.

She can set the key in an MDM (device management) profile or the local configuration file, or return it from a bootstrap server. If her MDM profile holds only app-behavior keys, the app ignores user or server values that could undo this key, so any such values she uses belong in MDM.